An empty result from a segment query should not be reported as "no changes" until the segment's `entityCount` has been checked. Segments in Common Room hold either contacts or organizations, and `memberSegmentId` matches only the contact-holding kind, a champion list being one example. Accounts are selected with `groupSegmentId` instead, and people at those accounts are found by placing an Organization group, with `target` set to "Organization" and that same `groupSegmentId`, inside the Contact filter. This guidance on the segments in `Me.segments` is part of the Common Room plugin's `watchlist` skill.